Step 6 of the initiating-coverage skill's Task 3 workflow, Final Price Target & Recommendation, produces an investment recommendation block. It states the current price with its date, a 12-month price target, the upside or downside percentage, a rating (BUY / OUTPERFORM in the made-up example), the valuation methodology with method weights, and the time horizon. The README of the anthropics/financial-services repository, where the skill lives, says outputs are draft analyst work product staged for human sign-off and that nothing in the repository constitutes investment advice.